**Q: Is there a stricter signal that Claude Code itself spawned my process? All our users are on recent versions.**

Use `CLAUDE_CODE_CHILD_SESSION`. From v2.1.172 onward, Claude Code sets `CLAUDE_CODE_CHILD_SESSION=1` in Bash tool commands, PowerShell tool commands and hook commands, and it appears only in subprocesses that Claude Code starts. That makes it the better gate for the `<claude-code-hint />` tag, the stderr line that recommends your official-marketplace plugin, whenever you can require v2.1.172 or later:

```shell
if [ -n "$CLAUDE_CODE_CHILD_SESSION" ]; then
  printf '%s\n' '<claude-code-hint v="1" type="plugin" value="example-cli@claude-plugins-official" />' >&2
fi
```

Replace `example-cli` with your plugin's name. The alternative, `CLAUDECODE`, is set by every version but also by IDE extensions in their integrated terminals.